**Embedding Claude Code's agent in an application you run**

Two conditions point to one Anthropic tool: your application is in Python or TypeScript, and you want Claude Code's agent inside it, in a process under your own operation. What you need then is a library that runs the Claude Code binary and supplies capabilities such as hooks, sessions, permissions, and built-in tools. The Claude Agent SDK is that library.